Investment Summary and Financial Performance are two of the chart groups in the initiating-coverage skill from Anthropic's anthropics/financial-services repository. Investment Summary holds only chart_01, Stock Price Performance, covering 12-24 months. Financial Performance holds six charts: chart_02 Revenue Growth Trajectory, chart_03 Revenue by Product, chart_04 Revenue by Geography, chart_10 Gross Margin Evolution, chart_11 EBITDA Margin Progression and chart_12 Free Cash Flow Trend.